**Race day details, with proof**

Runners ask a trail-race directory's assistant about cutoff times, course changes and required gear. Organizers revise these often, the events are obscure, and runners want to see which announcement an answer came from.

All three needs point to retrieval augmented generation (RAG), which retrieves relevant documents from an external knowledge base at runtime and passes them to Claude with the question. RAG is particularly useful when a task calls for up-to-date information, domain-specific knowledge or explicit citation of sources. It grounds the response in evidence from beyond the training data, lessens reliance on memorization and improves factual accuracy.

The benefit has a condition. RAG is only as effective as the knowledge base and the retrieved material are good and relevant, so the developer must keep announcements current and check that searches return the right race.